**The `worktree` object in the Claude Code status line JSON**

`worktree` describes the active worktree to a Claude Code status line script and exists only while the session is in a worktree session. Its fields are `name`, `path`, `branch`, `original_cwd` and `original_branch`. For hook-based worktrees, `branch` and `original_branch` may be absent even though the object itself is present.

```json
"worktree": {
  "name": "my-feature",
  "path": "/path/to/.claude/worktrees/my-feature",
  "branch": "worktree-my-feature",
  "original_cwd": "/path/to/project",
  "original_branch": "main"
}
```